No intent router splits up the conversation, and no collection of domain-specific agents sits in the background. A single model does the work, repeating a cycle until the goal is met: it reasons about what is wanted, explores context, acts through tools, picks up procedures from skills, asks clarifying questions and observes what happened. This standard agent loop is the core commerce agent architecture set out in Anthropic's September 2, 2026 guide to effective commerce agents.